# Questions and answers: deprecated credential values in Claude Desktop

Two managed keys are involved here. `inferenceGatewayAuthScheme` concerns authentication to an inference gateway, and `inferenceCredentialKind` names the kind of credential in use. Claude Desktop v1.40609.0 (2026-08-27) deprecated four usages and accepted them until October 7, 2026, 12:00 PM Pacific Time.

**Which of the four can keep inference from starting?**
The gateway value `"sso"` and the Vertex AI pairing of `"interactive"` with a workforce audience both carry that risk.

**What happens to `inferenceGatewayAuthScheme: "sso"`?**
It is reported as invalid after the cut-off. If no other credential field says how to sign in, the gateway connection has no credential and inference does not start. The substitute lives in the other key: `inferenceCredentialKind: "interactive"`.

**Why does `"interactive"` plus `inferenceVertexWorkforceAudience` break on Vertex AI?**
The audience no longer implies Workforce Identity after the cut-off. `interactive` then needs `inferenceVertexOAuthClientId`, and inference does not start when it is missing. Write `"workforce"` for Workforce Identity, or delete the audience when Google sign-in is meant.

**Is `inferenceGatewayAuthScheme: "auto"` handled the same way as `"sso"`?**
It is also reported as invalid, but the default, `bearer`, then applies. The fix is to write `"bearer"` or to remove the key.

**What replaces `inferenceCredentialKind: "oauth"` on Vertex AI?**
The value `"interactive"` does. Version 1.40609.0 started accepting it for Vertex AI, where it means Google sign-in. A leftover `oauth` is reported as invalid after the cut-off, and the kind is derived from the credential fields that are present.